# How to page through a Managed Agents session, newest events first

This procedure uses the Claude API's List Events endpoint for Managed Agents sessions, which is in beta. The goal is to collect a session's user messages and tool calls, starting from the most recent.

1. **Build the path.** Put the session's ID into `GET /v1/sessions/{session_id}/events`.

2. **Reverse the sort.** Results are sorted on each event's `processed_at` timestamp, oldest first by default (`asc`). Add `order=desc` to begin with the latest events.

3. **Choose the event types.** The `types[]` parameter takes the same strings that appear in the `type` field of returned events. Without it, the endpoint returns events of every type.

4. **Set a page size.** `limit` is an optional int32 that cannot exceed 1000.

5. **Add headers if you need them.** `anthropic-version`, `anthropic-beta` and `anthropic-workspace-id` are all optional on this endpoint.

The first request looks like this:

```
GET /v1/sessions/{session_id}/events?order=desc&limit=200&types[]=user.message&types[]=agent.tool_use
```

6. **Read the results.** The events are in the response's `data` array, each one a `BetaManagedAgentsSessionEvent`.

7. **Fetch the following page.** Take the `next_page` value from the response and pass it as the `page` parameter:

```
GET /v1/sessions/{session_id}/events?order=desc&limit=200&types[]=user.message&types[]=agent.tool_use&page={next_page}
```

The `page` value is an opaque cursor rather than a page number. Pass back the string that an earlier response supplied instead of parsing it or computing one yourself. A session with more than 1000 matching events cannot be read in a single request, so reading all of them requires the cursor.